A request to enlarge an MCP App view (a rendered instance of the app's UI) that fires on load or from a timer gets refused by Claude, because no recent click or key press happened in the view. Focus is a second requirement: the view has to hold it, which means the requesting button should leave `mousedown` uncanceled. After a refusal, the view remains in place and the returned `mode` is its existing mode. Both rules govern a `fullscreen` request made with the MCP Apps SDK's `requestDisplayMode` method, which belongs directly inside a click or key handler.